**Two cache settings aimed at the same final block**

A Claude API request can address its final block twice, once through a marker on that block and once through the request-level field. Conflicting cache lifetimes, such as 1 hour on one and 5 minutes on the other, produce a 400. Matching lifetimes are accepted, but the request-level field then adds nothing. In the example both say `"1h"`, so the top-level `cache_control` field, known as automatic caching, is a no-op.

```json
{
  "cache_control": {"type": "ephemeral", "ttl": "1h"},
  "messages": [
    {"role": "user", "content": [
      {"type": "text", "text": "Latest turn", "cache_control": {"type": "ephemeral", "ttl": "1h"}}
    ]}
  ]
}
```